**I want to delete a Claude Tag Bundle we no longer use, but claude.ai refuses. It's attached to a workspace and read-only mode is on. What's going on?**

For any Bundle other than the on-call Bundle or a channel's own Bundle, read-only mode refuses deletion while the Bundle is attached to a channel, group direct message, or workspace. Detaching it by hand first won't work either, because manually attaching or detaching such a Bundle on those three targets is also refused.

Attaching or detaching it anywhere else, for example on the Slack defaults (Claude Tag's **Slack** page in claude.ai), remains allowed and can affect what Claude can use in a channel. The Claude Tag API is in beta for Claude Enterprise organizations only.